When another participant asks to control the local camera, the Zoom plugin's `CameraControlManager` example for the Meeting SDK grants the request automatically. It checks that the request type is `CameraControlRequestType_RequestControl` and then calls `Approve()` on the request handler it was given. This logic sits in the class's override of the callback for incoming requests, `onCameraControlRequestReceived`, which takes `userId`, `requestType` and `pHandler`.

```cpp
// inside onCameraControlRequestReceived(userId, requestType, pHandler)
if (requestType == CameraControlRequestType_RequestControl) {
    pHandler->Approve();
}
```